After forty messages, the support team at a bike-rental company has agreed on how to handle a disputed late fee. Hana, the support lead, still has to write to the customer and record the reasoning, and both chores tend to slip until the next day.

When a thread has settled the question and only the doc, customer reply or ticket is missing, Claude Tag can produce it. Hana names the deliverable in the same Slack thread where the discussion happened. For the customer message she posts:

```text
@Claude draft a reply I can send to the customer based on this discussion. Keep it under 150 words.
```

For the internal record she posts:

```text
@Claude turn this thread into a one-page decision doc: what we decided, the options we rejected, and why.
```

Claude reads the thread and posts each draft there.